**Handoff note to a database administrator: PostgreSQL for self-hosted Claude Managed Agents**

The platform team is installing self-hosted Claude Managed Agents on a Kubernetes cluster. Its two Helm charts leave the database outside the cluster stack, so this note lists what the install needs from the database side.

**Version and reach.** The server requires PostgreSQL 16 or later, and the cluster has to be able to reach it.

**Role and database.** The platform team generates a password with `openssl rand -hex 32` and records it as `PG_PASSWORD` in a file named `secrets.env`, restricted with `chmod 600`. Connected as an administrator, for example through `psql`, run these statements with that value in place of `...`:

```sql
CREATE ROLE cma_server LOGIN PASSWORD '...';
GRANT cma_server TO CURRENT_USER;
CREATE DATABASE cma_server OWNER cma_server;
```

No tables need creating by hand, because the `cma-server` chart applies the schema. The `secrets.env` file is deleted once the Kubernetes Secrets exist.

**Two answers needed.** The server's connection string goes under `database.url` in `cma-server-values.yaml` and takes this shape:

```yaml
database:
  url: host=10.20.0.5 port=5432 user=cma_server dbname=cma_server sslmode=require require_auth=scram-sha-256
```

Please send the database's address, which replaces the sample host. Please also confirm whether the database stores passwords as SCRAM. If it does not, the platform team leaves `require_auth` out of the string.

**Restores.** The server encrypts the credentials that it stores, using the key `CMA_STORE__CREDENTIALS_ENCRYPTION_KEY`. A restored database needs that same key. The platform team keeps a copy of it outside the cluster, so any restore plan should name where that copy is held.